**Q: I spend a lot of the day away from my desk. I assumed Claude Science only runs on a computer, so is there any point in trying it from my phone?**

There is. Claude Science, the set of research plugins and interactive viewers in Claude, works in chats on a phone or tablet once the plugins have been added. Two things still call for a computer. The first is adding or managing the plugins, which you do at claude.ai/science. The second is exploring results in the interactive viewers, which requires opening the chat on a computer. In practice, you can set up at your desk, ask questions from your phone during the day, and reopen the chat on a computer when you want to use a viewer.